**Leaving redirected Ruby requests alone while rewriting the key header**

A request redirected to another origin no longer carries the API key in the Anthropic Ruby SDK, and code that rewrites headers for an `X-Api-Key` gateway should leave it that way. A guard handles this by comparing the `authorization` header with the bearer value that the SDK sends under Claude API version `2026-10-21`. Only matching requests get `authorization` replaced by `x-api-key`. The lambda holding the guard is handed to `Anthropic::Client.new` as `middleware:`.

```ruby
send_x_api_key = lambda do |req, nxt|
  next nxt.call(req) unless req.headers["authorization"] == "Bearer #{api_key}"
  nxt.call(req.with(headers: {**req.headers.except("authorization"), "x-api-key" => api_key}))
end

client = Anthropic::Client.new(api_key: api_key, middleware: send_x_api_key)
```